**Q: My app reads files off disk and hands them to Claude Sonnet 5.6. Some come from places the user wouldn't vouch for. Can I paste their contents into the user message?**

No. When a file is one your user wouldn't expect Claude to trust, send it only in a `tool_result` block, the content block that carries a tool's output. This is the rule for conversations that use preserved thinking, which decides which thinking blocks from earlier turns a model such as Claude Sonnet 5.6 can reuse when you send them back. Placement is worth getting right up front, because cleanup costs reasoning: if you later strip injected text from the history, you also have to remove every thinking block after the first place it appeared.